Oleksandr already has a Python function called `read_document` in his team's knowledge-base code. He wants to offer it to Claude under a more telling label, with a sentence on what it does, and without renaming the function.

The `@mcp.tool` decorator of the MCP Python SDK takes the tool's name and description as arguments, and that name can differ from the function's. Each parameter gets a type hint and a description through pydantic's `Field`. In code written for version 1 of the SDK, with `mcp` as the `FastMCP` server object and `docs` as a dictionary of documents, it looks like this:

```python
@mcp.tool(
    name="read_doc_contents",
    description="Read the contents of a document and return it as a string."
)
def read_document(
    doc_id: str = Field(description="Id of the document to read")
):
    return docs[doc_id]
```

The tool is named `read_doc_contents`, while the Python function stays `read_document`. The SDK turns the signature into the JSON schema.